User profile setup for the Claude API has three steps, where "end customers" means customers using Claude through your product or platform:

1. Create a user profile per end customer, and send its ID on every request you make for them.
2. Check that end customers' requests carry a user profile ID.
3. If you offer end customers zero data retention (ZDR) in promptable offerings on certain models, accept terms covering their traffic, then check which end customers are eligible and split traffic into workspaces.

The third step can begin before the other two are finished.